A junior developer at a publishing house has been told to make the company's back catalogue searchable through an assistant that uses Claude on Google Cloud's Vertex AI. He knows that the books must be broken into smaller pieces so relevant ones can be fetched and placed in a prompt, but he wants a map of his options before writing code.

This design is RAG (Retrieval Augmented Generation), and the splitting step is text chunking. Three primary strategies exist, each with its own advantages and trade-offs:

- **Size-based** chunking divides text into strings of equal length.
- **Structure-based** chunking splits on document structure, such as headers, paragraphs or sections.
- **Semantic-based** chunking groups related sentences or sections using NLP (natural language processing) techniques.

The right choice depends on the use case, so he should first look at what his files are like and then test a simple option on them.